# The `system` parameter

`system` is the optional top-level parameter that holds the system prompt in a Claude API request, such as one to the beta `POST /v1/messages/count_tokens` endpoint. A system prompt provides context and instructions to Claude, for instance by specifying a particular goal or role. The parameter accepts either a string or an array of text blocks. This fragment of a request body uses the string form:

```json
{
  "system": "You are a patient math tutor.",
  "messages": [{"role": "user", "content": "Hello, Claude"}]
}
```